Customer-owned storage in Enterprise Frontier Safeguards (EFS, in beta on Claude Platform) keeps a workspace's Sealed Safety Data in a bucket in your cloud account, but not from the moment you put the workspace on it. First confirm that new objects arrive. Then wait 10 more minutes before sending traffic that you need stored there, since Anthropic's servers don't all pick up the change at once. Until then, send only test requests with no sensitive data, because the Sealed Safety Data might go to Anthropic-managed storage.